**A colleague told me Claude Cowork has plugins for particular jobs and that Anthropic's guide explains them. I work in marketing. Is she right?**

She is. The Claude Cowork product guide, which Anthropic published on June 5, 2026, explains how to use plugins for specific kinds of knowledge work. Marketing is one of the two examples Anthropic gives in announcing the guide, and product management is the other. Both are offered as examples of such work, not as a complete list. Claude Cowork is Anthropic's knowledge work agent, and Anthropic names plugins, alongside workflows and habits, among the things the guide shares for turning ideas into polished deliverables.